An administrator in a Claude Enterprise organization who wants to see who has been given a member-owned Plugin needs a list of that Plugin's shares. The list shows whether the owner shared it with the whole organization, with an RBAC Group, or with a single member, and the newest grants come first. The Plugins API in the Claude API provides this through List Plugin Shares, called as `GET /v1/organizations/plugins/{plugin_id}/shares` with the Plugin's ID in the path.